A workflow run in Claude Managed Agents (beta) is the background execution of a dynamic workflow, a program the agent writes to run many agents in phases. You can follow the run by its phases, and you can read each of its threads. The agent, however, cannot send follow-up messages to a run's threads. The server archives every one of those threads by the end of its run.